**How Claude Approvals combines matching rules**

Claude Approvals takes the strictest of the verdicts that apply when a changed file matches more than one rule in `.claude/approvals.yml`. The enforced starter policy shows the effect. Its first rule matches every file and allows one person when Claude's review passes, while its second rule asks for two:

```yaml
paths: ["**/.claude/**"]
nested: inherit
verdict: { claude: comments, seats: 2 }
```

A file under any `.claude/` directory, the policy file included, matches both rules and therefore needs two people.